To recover the text of a file that Claude worked with, a Claude Enterprise reviewer looks at the tool calls in the conversation, the only place such contents surface in a Compliance API session transcript. Anything other than text is unavailable: silently left out means a remote (cloud) session, while a placeholder means a local (on-machine) one. Getting the path of the file without its body is the behavior of OpenTelemetry logging for Cowork and Claude Code, unless Claude Code's optional, size-capped content setting is turned on.